Claude Academy's AI Fluency for Small Businesses course recommends identifying four things before writing a detailed AI prompt about regulations, compliance requirements or industry trends:

- The specific regulation, policy or trend to understand.
- The business context: what is sold or provided, where the business operates, who its customers are and why the topic matters.
- What needs to be known: impact on the business model, compliance steps, deadlines, cost implications or competitive considerations.
- The time frame or geographic scope: local, state or federal, and any recent changes in the past year.